Lena manages a coworking space's door control tools and wants the unlock permission to reach exactly one agent. She wonders whether bundling permissions into a staff group would save clicks. Her agents run on a self-hosted Claude Managed Agents deployment, and a Keycloak realm accepts the workload authorization grants that it signs.

The setup rules out bundles. Each of the MCP server's scopes gets its own realm role, and that role holds no other role. Lena keeps it out of the realm's default roles and out of every group.

She then opens the client scope that carries the same scope's name and assigns the role on its **Scope** tab. Forgetting this step has a wide effect, because a client scope with no role goes to every agent. Finally, only the users of agents that have the unlock scope receive the role, on their **Role mapping** tab.